**Workflows and multiagent configuration for Managed Agents in Python**

Developers who want workflows in Managed Agents, a multiagent configuration, or a way to filter threads by status received all three in the Anthropic Python SDK on 2026-10-09. Typed access to the unified analytics metrics for Chat and Cowork arrived that day as well. The version number to look for is 1.13.0.